# Reference: which tool supplies which figure in `performance-insights`

The `performance-insights` skill, part of the merchant agent in Anthropic's anthropics/commerce-agents repository, assigns each kind of figure to a tool.

| Needed | Tool |
|---|---|
| Headline figures, the prior period (`compare_to` and the change percentages), alert counts | `get_business_snapshot` |
| One metric over time, optionally narrowed to a segment | `query_metrics` |
| Margin and stock | `get_pricing_context` and `get_listing` |
| Campaign spend and revenue | `get_campaign_performance` |
| Arithmetic over whole series or many listings | `run_analysis`, when that tool is present |

**Order of reads.** The snapshot for the period asked about comes first, and later figures are read against what it returns. `query_metrics` follows, narrowed to a segment when the question concerns only part of the operation.

**What the snapshot lacks.** Margin, stock, campaign spend and campaign revenue are not in it, so they need the separate tools listed above.

**Heavier arithmetic.** The skill names three kinds of question for `run_analysis`: how closely two metrics track each other, a segment's share week by week, and a ranking on a ratio. The agent is told to quote the tool's findings and not to recompute them.

**Missing series.** A request can come back as an error, as an empty series, or under a different metric name than the one asked for. The skill treats these as a series the backend does not hold. The agent is to report it as unavailable and say which question stays open as a result.

**Derived figures.** A run rate, a shortfall or a sell-out date at the current pace is something the agent works out from returned data. Each is to be shown with its inputs beside it.